**A whole team blocked by an organization policy**

Graham is an Owner of his company's Claude organization. Several developers have sent him the same screenshot: when they try to open a pull request from Claude Code, it prints `Bundled skills are disabled by your organization's policy`.

This message can come from `/ship`, the Claude Code command that opens a pull request or merge request, and from `/steward`, which starts Claude's ongoing work on a pull request that's already open. In both cases the command prints the message without starting. A developer who sees it should ask an Owner to turn on **Plugins and skills**, so the developers were right to contact Graham.

Graham opens the admin settings at https://claude.ai/admin-settings/skills?tab=policy and turns on **Plugins and skills** there.